**Cost of each cache usage field in the Claude API**

`cache_creation_input_tokens`, the usage count of tokens written to the prompt cache, is billed at about 1.25x. `input_tokens` covers uncached tokens, which cost the full price. `cache_read_input_tokens` holds the tokens served from the cache, and these are discounted. The size of that discount depends on the model, so no single cache read figure applies to every Claude model.